**Q: I dug into our slowest Claude API sessions. The model isn't doing more work in them; they just stall partway. What do I adjust?**

When a few tasks are far slower than the rest and stalls are the cause, there are three levers. Review your retry settings. Leave rate-limit headroom rather than running right at your limits. Run compaction off the user's path, so nobody is left waiting while it happens.

Having the diagnosis first was the right order, because other causes of slow outliers call for other tools: limits and signals are for long work, and hedged requests are for variance. After changing one of the three, measure whether the slow tasks actually got faster before counting it as fixed.